**One Slack workspace, one Claude organization**

A Slack workspace can't be paired with two Claude organizations simultaneously. When a pairing already exists, an attempt to link the workspace to a second organization with a pairing code fails. Companies that run several Claude organizations often find that a test or trial org holds the earlier pairing, so those are worth checking. The Claude Tag setup page reports the conflict by rejecting the code and stating that the workspace is already connected to a different organization.